A call to the Claude Enterprise Plugins API is refused when it originates in a sandbox where Claude executes code and the sandbox's network access is restricted. Making the same call from somewhere outside that sandbox is the remedy. The refusal has HTTP status `403`, and the error body identifies this particular cause with the `error_code` value `sandbox_egress_restricted`.